The `vsql-extension-builder` workflow, which builds VillageSQL (MySQL) extensions as part of the VillageSQL Skills plugin for Claude, can continue after a session interruption. A user says `resume` at any point, and the workflow picks up from the last completed gate. Gates are the strict quality checks attached to the phases of its 7-phase process.